**Just landed on the Start tier. What numbers do I get per Claude model?**

These are the Start tier's standard Messages API limits in requests (RPM), input tokens (ITPM), and output tokens (OTPM) per minute:

| Models | RPM | ITPM | OTPM |
| --- | --- | --- | --- |
| Opus 5.6/5.5, Sonnet 5.6/5.5, Haiku 5.5 | 4,000 | 2,000,000 | 400,000 |
| Opus 5, Opus 4.x, Sonnet 5, Sonnet 4.6, Haiku 4.5 | 1,000 | 2,000,000 | 400,000 |
| Fable 5.2, Fable 5.1/Fable 5 | 4,000 | 500,000 | 100,000 |

Each comma-separated entry has its own set of limits. Models joined by a slash share one set, as do the Opus 4.x models. The figures are maximum allowed usage, not guaranteed minimums.